A video-captioning company has nearly finished moving self-hosted Claude Managed Agents on Google Kubernetes Engine (GKE) from Agent Sandbox `v1alpha1` to `v1beta1`. An engineer worries about leftover disks once older sandboxes are deleted, and starts drafting a cleanup script.

Step 6 of the move handles this by updating owner references, the metadata that names the object owning a resource. With it done, deleted sandboxes don't leave volumes and Secrets behind. The loop finds persistent volume claims, Secrets, pods and Services whose first owner reference still has the API version `agents.x-k8s.io/v1alpha1`, and replaces that value:

```bash
for object in $(kubectl -n cma get pvc,secrets,pods,services -o jsonpath='{range .items[?(@.metadata.ownerReferences[0].apiVersion=="agents.x-k8s.io/v1alpha1")]}{.kind}/{.metadata.name} {end}'); do
  kubectl -n cma patch "$object" --type=json -p '[{"op":"replace","path":"/metadata/ownerReferences/0/apiVersion","value":"agents.x-k8s.io/v1beta1"}]'
done
```

He runs it for each environment's namespace, substituting that namespace for `cma`. The step is safe to repeat.